An administrator at a boat-building firm, where designers use Claude through a Claude Enterprise organization, starts a spreadsheet to collect one identifier per team for the policy on the firm's encryption key. The sheet has rows for hull design, rigging and sales.

One row is enough. The identifier is the compartment ID, the value that an AWS KMS key policy lists to limit who uses the key in Anthropic's customer-managed encryption key (CMEK) setup, and a Claude Enterprise organization has just one.

It is found in claude.ai. Under Organization settings, the administrator opens the Data and privacy page at https://claude.ai/admin-settings/data-privacy-controls, goes to the Encryption keys section and copies the compartment ID from the key there. In the `AllowAnthropicCMEKCrypto` statement of the key policy, that ID fills the placeholder in this entry:

```json
"StringEqualsIfExists": {
  "kms:EncryptionContext:anthropic:compartment_uuid": ["<COMPARTMENT_UUID>"]
}
```